**Q: My Python Agent SDK run ended with `subtype="success"`, `is_error=True` and a blank `result`. It wasn't a refusal. How am I supposed to debug that?**

When a `ResultMessage` has that combination and `stop_reason` is neither `"refusal"` nor `"tool_deferred_unavailable"`, the turn ended on an error that Claude Code reported in place of a model response, such as an API error. Three fields describe it: `terminal_reason` gives the cause, `result` holds the message, and `api_error_status` holds the HTTP status when the API returned one.

A blank `result` is possible here. It contains the API error string only if one is available, so also check `api_error_status` and the content of the preceding `AssistantMessage`, the assistant response that came before the result.

```python
def log_error(message):  # message is a ResultMessage
    print(message.terminal_reason, message.api_error_status, message.result)
```